A growth rate or market share that agrees with the figure IDC would publish, along with a citation to the underlying IDC document or dataset on every answer: this is what Anthropic's article on IDC Research (IDC) says customers get in Claude. The stated reason for the agreement is that Claude works from the data and definitions IDC's own analysts use. Those are supplied to Claude by IDC Quanta, IDC's technology intelligence platform.